A bakery owner named Luis has a list of worries: he doesn't know which words customers search for, who links to his site, how his rivals rank, whether AI chatbots ever name his shop, or where he appears on the map in different parts of town. He asks whether one tool covers all of it. The Seo Pop plugin in the Claude marketplace lists, on its own listing, site audits, keywords, backlinks, competitors, rank tracking and content briefs. It also lists mentions in ChatGPT, Gemini and Perplexity, along with Business Profile and Maps rank grids. Backlinks are links from other sites pointing to his. Each item on Luis's list matches something the Seo Pop listing names, so he can add the plugin from claude.com/marketplace/plugins/seo-pop with "Add to Claude."